An `enum` in a structured outputs schema lists the allowed values, but Claude Mythos Preview and models at version 5.5 or lower may not reproduce their capitalization. Take this schema:

```json
{
  "type": "string",
  "enum": ["Conversation Topic 1", "Conversation Topic 2", "Conversation topic 3"]
}
```

The output might be `"Conversation Topic 3"`, whose capital T matches nothing in the list exactly. The response still completes normally, without an error or a special `stop_reason`. Compare enum values case-insensitively in application code, and don't define values that differ only in capitalization.